The shared Compliance API rate limit is one of two limits that apply to the remote session endpoints, which return cloud Cowork and Claude Tag sessions to Claude Enterprise organizations. Each request to `GET /v1/compliance/apps/sessions/remote` or `GET /v1/compliance/apps/sessions/remote/{session_id}/messages` counts against that shared limit and also against a second request budget that is specific to these two endpoints.